**Idea: an agent that checks whether our README still matches the code. Can one session hold both prose and source files?**

It can. In Claude Managed Agents (beta), an agent handles mounted documents such as `.md` and `.txt` files and also source code, including `.py`, `.js`, `.ts`, `.go` and `.rs`. Other languages are fine too, since that list isn't exhaustive. Add one entry per file, up to 500 per session. A Python SDK example:

```python
resources = [
    {"type": "file", "file_id": "file_abc123", "mount_path": "/README.md"},
    {"type": "file", "file_id": "file_ghi789", "mount_path": "/src/main.py"},
]
```

Both land under `/mnt/session/uploads/` as read-only copies, so a corrected README has to be written to a new path, such as one in `/mnt/session/outputs/`.